Production telemetry that tracks lost reasoning on the Claude API needs an identifier that survives from one request to the next. When the preserved-thinking check, on a model such as Claude Mythos 5.1, drops a replayed block, the response's `input_transformations` entry supplies only a location for it. Look that `path` up in the body that the client sent, and see which type of block sits there. A `redacted_thinking` block is keyed by its `data` field. An ordinary `thinking` block is keyed by its `signature`.